**The disposable workspace in agent evals**

A disposable workspace is the throwaway environment in which an eval executes a task given to a Claude agent that acts on its surroundings, such as a coding agent. Once the run ends, code inspects the end state, meaning whatever the agent left in that workspace, and produces the score. The transcript is a poor substitute for this inspection. It holds the agent's narration of its work, so an LLM judge (a model used as grader) that reads it ends up scoring the story and not the work.